**Two Bundles in one Slack channel disagree: one has our repo as read-only, the other as writable. Does the stricter setting win?**

It doesn't. Placing a GitHub repository in a Claude Tag Bundle's `read_only_repositories` list means that this particular Bundle grants reading and not writing. It doesn't cancel what other Bundles grant. In any Slack channel where another Bundle gives write access to the repository, Claude can still write to it.

For your channel, that means Claude can write. To find the grant, read the other Bundle's lists with the Claude Tag API (beta, Claude Enterprise organizations only) and look at `repositories`, its write access list. The repository may appear there by name or be covered by an `owner/*` entry.